**Q: Chromium and rootless podman need user namespaces. Can they get them inside the Claude Code sandbox on Linux?**

They can if you turn on `sandbox.allowNestedUserNamespaces`, a setting that Claude Code 2.1.305 (October 20, 2026) added. It lets sandboxed commands on Linux create user namespaces, and Chromium and rootless podman are the two example programs given for it. The setting has a real security cost: allowing nested user namespaces lets sandboxed commands get around the sandbox's file protections. That applies to sandboxed commands in general, and not only to the browser or container tool you had in mind. Weigh that loss of file protection before you enable it.